Before her next live show, a podcast producer asks for a phone app that listeners and the presenter can both use to join the broadcast. She would like a written transcript and a way to keep order, and she is unsure whether everything else has to be switched on too.

The closest fit is the "Creator/live event companion" scenario in the Zoom Plugin's Video SDK React Native reference. The Zoom Plugin is a partner-built Claude plugin for Zoom integrations, found in the anthropics/knowledge-work-plugins repository on GitHub.

In this scenario, audience or host clients join custom sessions, so the pattern covers both the listeners' side and the presenter's side. Features are enabled selectively, and the reference names four: transcription, recording, share and moderation. The producer's developer can enable transcription and moderation for this show and leave recording and share off.